**Q: My research agent's context fills up with raw search results and abandoned leads long before it writes anything useful. Does the Claude Agent SDK have a way to keep that mess out?**

Move the searching into a sub-agent. In the Claude Agent SDK for Python, a sub-agent is a worker you define with `AgentDefinition` and the main agent invokes through the `Task` tool. It has its own isolated context window, so its tool calls, back-and-forth and dead ends all stay there. The main agent receives only the findings. If a researcher took twelve tool calls and three dead ends to reach an answer, the main agent sees the answer and none of that trail. Using sub-agents this way is a form of context engineering: the main agent's context window stays clean.